**Which host does Claude Desktop talk to when it uses Bedrock Mantle? I run our firewall. Also, is there a FIPS version of it?**

With the Amazon Bedrock Mantle provider, Claude Desktop on 3P (third-party inference) reaches `bedrock-mantle.<region>.api.aws`, where `<region>` is your AWS region. For `us-east-1`, that is `bedrock-mantle.us-east-1.api.aws`. If you set `inferenceBedrockBaseUrl`, the app connects to the host in that value instead. Either way, the host appears automatically in the **Egress** section of the in-app configuration window, so you can read it there. On your second question, the `.api.aws` zone has no FIPS endpoint variant.